A veterinary clinic's scheduling assistant, written in Ruby, has a leftover setting meant to keep long booking chats short. A developer finds `compaction_control:` in the call to `client.beta.messages.tool_runner` and wonders whether to carry it into the upgrade.

It should be deleted. In v2 of the Ruby SDK, which uses Claude API version `2026-10-21`, the tool runner's `compaction_control:` option is gone. It had already stopped working in v1.74.0, where passing it raised an `ArgumentError`.

The option controlled client-side compaction, in which the client sent an extra request to summarize the conversation. Server-side compaction now does the summarizing inside the API. It is turned on with `betas: ["compact-2026-01-12"]` and a `context_management:` edit of type `:compact_20260112`, whose trigger threshold must be at least 50,000 tokens.